**We use Claude through a cloud provider. Can I just accept the ZDR terms and call it done?**

*I figured clicking accept switches zero data retention on immediately.*

That isn't safe to assume on any cloud platform. Talk to your Anthropic account team before anyone accepts the Platform Zero Data Retention terms, which let you offer zero data retention (ZDR) to your own customers. The team might have to set up access, and you should treat ZDR as unconfirmed until they tell you it's on.

The opposite surprise is possible too. On Claude Models on Google Cloud (Google managed), acceptance can give ZDR to an entire linked Google Cloud project, so review how to keep ZDR off a project before accepting.